**How to confirm that prompt caching works in a Go conversation loop**

This procedure applies to the Claude API through the Anthropic Go SDK. It uses two tools: the usage counters on each response, and cache diagnostics, a request field named `Diagnostics` that refers back to the preceding message.

1. Mark the system prompt for caching. The constructor below gives the default lifetime of 5 minutes.

```go
System: []anthropic.TextBlockParam{{
    Text:         longSystemPrompt,
    CacheControl: anthropic.NewCacheControlEphemeralParam(),
}},
```

2. On the opening request there is no earlier message to point at, so send an explicit null. An empty `anthropic.DiagnosticsParam{}` will not do, because it puts nothing in the request. Import `github.com/anthropics/anthropic-sdk-go/v2/packages/param` for the null helper.

```go
Diagnostics: anthropic.DiagnosticsParam{PreviousMessageID: param.Null[string]()},
```

3. Keep each response. On the second request and every one after it, pass the ID of the message that came just before. Here `previous` is that stored response.

```go
Diagnostics: anthropic.DiagnosticsParam{PreviousMessageID: anthropic.String(previous.ID)},
```

4. After each call, print the two cache counters from the response's usage data.

```go
fmt.Println("created:", resp.Usage.CacheCreationInputTokens)
fmt.Println("read:", resp.Usage.CacheReadInputTokens)
```

These two fields, `CacheCreationInputTokens` and `CacheReadInputTokens`, are how a Go program verifies cache hits. The `Diagnostics` field belongs on all turns of the conversation, so build it into the function that constructs requests, with one branch for the first turn and one for the rest.